Zero data retention (ZDR) for a platform's end customers shares one thing with Enterprise Frontier Safeguards (EFS): the mark that identifies a customer as eligible. It keeps two things separate, namely its terms and its workspace. The shared mark determines where a platform looks up a ZDR customer's status, which is `programs.efs.status`, written `Programs.Efs.Status` in C# and Go.